Restaurant owners and diners on a review site get the same message whenever a post disappears: "Removed for violating guidelines." Support tickets pile up asking which guideline and why, and the existing classifier outputs only a score that nobody can explain.

Claude suits content moderation in which decisions need interpretable reasoning. It can generate detailed and coherent justifications for its moderation decisions, so an application can give clear explanations to users or, where that applies, to regulators. This transparency matters for building trust and for keeping moderation practices accountable.

For the review site, the developer first assembles examples of reviews that should be flagged and reviews that should stay, then turns them into a well-defined list of moderation categories. The prompt defines those moderation needs and asks Claude for an explanation along with each flag, which the site can show to the author in place of the generic notice.